**Q: What do I have to configure before the SDK can call Claude Models on Google Cloud (Anthropic managed)? And where do I paste the endpoint URL?**

You don't paste one. Claude Models on Google Cloud (Anthropic managed) is the Anthropic-operated Claude API reached through a Google Cloud project, and its SDK clients (in beta) are configured with three values: your Google Cloud project ID, an Anthropic workspace ID, and a location. The client assembles the endpoint URL from those, so SDK code should never contain a hand-written endpoint.

In Python:

```bash
export ANTHROPIC_GOOGLE_CLOUD_PROJECT=my-project
export ANTHROPIC_GOOGLE_CLOUD_WORKSPACE_ID=wrkspc_...
```

```python
from anthropic import AnthropicGoogleCloud

client = AnthropicGoogleCloud()
```

The third value, `ANTHROPIC_GOOGLE_CLOUD_LOCATION`, defaults to `global`, so this example leaves it unset.